**Does the preserved-thinking self-test need one of my saved transcripts to get a signed thinking block from?**

No, it makes its own. The first request of `drop_block_probe.py --self-test` is a one-turn conversation with your target model, say Claude Opus 5.5, and its purpose is to mint a thinking block. That block's `signature` records the conversation that produced it.

Request two is the control. The probe replays the block honestly as turn two, with nothing earlier changed, and the response should contain an empty array:

```text
input_transformations: []
```

A drop at this stage would mean that something in the probe's path is editing the history, and you should stop there. The empty array alone doesn't show the check is running; that evidence comes from the third request, which edits the first user message.